A newly hired treasurer inherits a long list of crypto wallets and wants to know how many exist, which are empty, and which nobody bothered to name. The TRES Finance Organization Wallets report (INTERNAL_ACCOUNTS) is the starting point. The tres-report-analyzer skill, part of the TRES Finance plugin for Claude Code, follows a playbook checklist for that report's raw_data tab. Claude is told to give the total wallet count with a breakdown by type, the total fiat value across all wallets, and the split between active and inactive wallets. It reports platform distribution, meaning how many wallets there are per chain. It checks for wallets with zero balance and wallets missing a name, and it identifies recently added wallets using the Added Date column.